When the "Chat" and "Cowork" options have disappeared from the Claude message box, chat and Claude Cowork have been combined for that user. This is the new Claude experience. Pro, Max, and Ultra plans are receiving it through a rollout. For Enterprise plans, and for Team plans in beta, access depends on Chat and Cowork unified being turned on.